`starting_at` tells the Claude Code Analytics API which day to report on. It is a required string on `/v1/organizations/usage_report/claude_code`, written as a UTC date in YYYY-MM-DD format. Despite its name, the parameter does not open a date range: the response covers that single day and nothing after it. The endpoint belongs to the Admin API, so the request below authenticates with an Admin API key.

```bash
curl "https://api.anthropic.com/v1/organizations/usage_report/claude_code?\
starting_at=2025-09-10" \
  -H "anthropic-version: 2026-10-21" \
  -H "x-api-key: $ANTHROPIC_ADMIN_KEY"
```